A platform engineer wants comparable numbers each time her team edits an Agent Skill, and she wants those numbers in the team's own tooling. Skill-creator's benchmark mode, announced by Anthropic on March 3, 2026, runs a standardized assessment using the author's evals, the tests that check Claude does what is expected for a prompt. It tracks three things: eval pass rate, elapsed time and token usage. She can run it after model updates or while iterating on the skill itself. The evals and their results stay with the author, so she can store them locally, integrate them with a dashboard, or plug them into a CI system.